We run IronFlock on our own installation on site. My understanding is that the IronFlock plugin for Claude is aimed at the cloud version, and there's a second plugin for a local setup. Have I got that right?

That matches how the IronFlock plugin is described in the Claude marketplace. The main IronFlock plugin connects Claude to IronFlock in the cloud with browser sign-in. For a direct connection to a local IronFlock installation, you add the IronFlock Appliance plugin. The Appliance plugin is optional and is offered as an addition to the IronFlock plugin, so someone who only uses IronFlock in the cloud doesn't need it, while a team like yours with a local installation would add it to get that direct link.